**Vertex US multi-region and claude-mythos-preview in PHP**

Two needs were met by a single Anthropic PHP SDK release on 2026-04-07: reaching the Vertex US multi-region endpoint, and working with the `claude-mythos-preview` model. Both arrived in version 0.10.0 of `anthropic-sdk-php`. The Vertex EU region was not listed in that release and followed three days later, in version 0.14.0 on 2026-04-10.